**Comparison: Three Ways the Whatagraph Marketing Plugin Watches Ad Accounts**

The Whatagraph Marketing plugin in the Claude marketplace includes three items that monitor client accounts: `daily-check`, `account-changes` and `portfolio-check`. The plugin's listing gives each a different focus.

| Item | What it is | How the listing describes the result |
|---|---|---|
| `daily-check` | A morning check of every client's ad accounts | Yesterday is set against the recent average |
| `account-changes` | A view of what changed in the ad accounts | Changes are shown by client and ranked by how much spend is at stake |
| `portfolio-check` | A read-only health sweep across every client and ad account in Whatagraph, in one pass | One table puts the accounts that need attention first |

The morning check is oriented toward symptoms. Besides comparing yesterday with the recent average, `daily-check` looks for spend that is moving without results, for campaigns that stopped delivering, and for cost per result that falls outside range.

By contrast, `account-changes` is concerned with events at four levels of an account: campaigns, ad sets, ad groups and ads. It reports those that started, those that stopped and those whose spend moved sharply. Its ordering follows the money, so the change with the most spend at stake ranks highest.

Breadth is what distinguishes `portfolio-check`. The listing says to use it when the user manages several clients, and it condenses the whole sweep into a single table. Of the three, it is the one that the listing explicitly labels read-only.